**`client.beta.sessions.events.send` with a single tool result**

`client.beta.sessions.events.send` in the Python SDK takes a list of `events`, but tool results for workflow run threads in Claude Managed Agents (beta) each belong in a request of their own. The server refuses the whole request when it refuses any one event in it. Here `answers` is your own list of call IDs and output text:

```python
for call_id, text in answers:
    try:
        client.beta.sessions.events.send(
            session_id,
            events=[
                {
                    "type": "user.custom_tool_result",
                    "custom_tool_use_id": call_id,
                    "content": [{"type": "text", "text": text}],
                },
            ],
        )
    except anthropic.BadRequestError as error:
        print(f"Refused: {error.message}")
```